**Q: I always assumed that launching Claude Code in my editor's built-in terminal keeps the IDE extension installed and current. On my new laptop nothing got installed. Is it broken?**

Nothing is broken, because that behavior was removed. Claude Code 2.1.318 (November 4, 2026) stopped installing or updating the IDE extension when Claude Code is started in an IDE terminal. This covered both first-time installs and updates to an extension you already have.

You have two ways to do it yourself. One is to start Claude Code in a terminal outside the editor and run the `/ide` command there. The other is to open your editor's extensions view and install or update the extension from it.